"Won't the newer model cost more?" asks the finance lead at a company that generates patent landscape reports with Claude Opus 5. The developer has been holding off on an upgrade on that assumption.

The launch prices point the other way. Claude Opus 5.5 (`claude-opus-5-5`) launched on September 22, 2026 with lower rates per MTok, meaning per million tokens:

| Model | Price per MTok |
|---|---|
| Claude Opus 5.5 | $4 / $20 USD |
| Claude Opus 5 | $5 / $25 USD |

Both Claude Opus 5.5 figures are 20% below their Claude Opus 5 counterparts. The price of a cache read differs by model, so it needs checking separately. The developer should also review the request code before switching, because thinking can't be disabled on Claude Opus 5.5 and `tool_choice` types `any` and `tool` return a 400 error.